**Three Time Horizons in the vidIQ Plugin for Claude**

Three components of the vidIQ plugin in the Claude plugin marketplace look at a YouTube channel over different stretches of time. One reviews a multi-week window, one examines a video that has just been published, and one looks ahead to the next video.

| Component | What it examines | Basis | Result |
|---|---|---|---|
| `vidiq-channel-audit` | An authorized channel over 30, 60, or 90 days | Performance, formats, portfolio patterns | Evidence-led recommended actions |
| `vidiq-new-upload-review` | A new upload in its first hours or days | The channel's performance at the same publication age | Advice to wait, inspect packaging, or reassess |
| `vidiq-next-video-planner` | Original next-video opportunities for an authorized channel | Channel fit, competitors, outliers, search demand, trend timing | A ranking of opportunities |

The audit has the widest window. It compares how a channel has performed, which formats it has used, and what patterns run across its portfolio. Its role ends at recommendations: `vidiq-channel-audit` does not generate content and does not change state.

The upload review narrows attention to a single video. Its yardstick is publication age, meaning how long a video has been published, so a new upload is measured against how the channel performed at that same point.

The planner concerns videos that have not yet been made. It weighs five signals to rank original ideas, and the plugin's listing recommends it for selecting topics and for writing evidence-based briefs.